Artemis, a security platform built on Claude, changed investigation times for one enterprise customer, according to Anthropic's case study. Before Artemis, that customer's security team averaged two hours per investigation. With the platform in place, the same cases produced structured, evidence-cited reports and response actions in less than five minutes. The figures concern this single customer.